# The Research Summary Document

The deliverable of Research Only mode in the clinical-trial-protocol skill, part of Anthropic's anthropics/healthcare repository, is a markdown file saved as `waypoints/research_summary.md`. Claude writes it after Step 1, the research step, from the intervention details in `waypoints/intervention_metadata.json` and the findings in `waypoints/01_clinical_research_summary.json`. Its template has seven headings:

```markdown
## Intervention Overview
## Similar Clinical Trials
## FDA Regulatory Pathway
## FDA Guidance Documents
## Study Design Recommendations
## Key Insights and Recommendations
## Next Steps
```

The intervention overview states the type (device or drug), the indication, a brief description and the mechanism of action.

Evidence from earlier studies follows. The template asks for the top 5-10 similar trials, each given with its NCT ID (a trial identifier such as "NCT04267848"), title, phase, status and key findings.

Under the regulatory heading, the summary names a recommended FDA pathway. The template's examples are 510(k), PMA, De Novo, IND, NDA and BLA, and the list is open-ended. The recommendation comes with a regulatory basis, which is the rationale for the selection, and with key requirements, which are the major regulatory considerations. The guidance heading lists relevant FDA guidance documents with links and key excerpts.

Four items make up the study design recommendations: a suggested study type such as RCT or single-arm, a phase recommendation, primary endpoint suggestions based on similar trials, and sample size considerations, which the template marks as preliminary thoughts.

The last two headings hold synthesized recommendations for protocol development and next steps for a user who wants to proceed to a full protocol.